Ask Claude is a panel in the Claude for Government admin portal. Administrators use it to put questions to Claude about Claude for Government as a product and about their own deployment. Typical questions include what a particular setting does and which members are near a usage limit. The panel is read-only: Claude can read parts of the deployment to form its answer, but it can't change anything.